**When the Anthropic account team supplies the tunnel check**

An MCP tunnel running a release older than 3.0.0 needs its check requested from the Anthropic account team, and no certificate should be revoked in the meantime. This comes up in Claude Enterprise after a compromised tunnel has been archived, when every tunnel must be checked before the response moves on. The trigger is a possibly exposed cluster or host, combined with a tunnel page that displayed either a **Beta token** or the message "Use connect tokens for this tunnel."